Lena runs infrastructure for a game studio whose Claude Desktop on third-party (3P) installs connect to a Claude apps gateway. Artists report `no credential configured for provider "gateway"`, and she has spent an hour hunting through the gateway's configuration for somewhere to put `inferenceCredentialKind: "interactive"`.

That place doesn't exist. A Claude apps gateway is a bootstrap server, meaning a server that Claude Desktop gets its configuration from, and it sets the connection keys in its response itself. The key can't be added in the gateway's configuration. Earlier gateway versions send `inferenceGatewayAuthScheme: "sso"` in place of it.

Lena can fix either side. One route is to upgrade the gateway to the current Claude Code version, then quit and reopen Claude Desktop. The other is to update Claude Desktop to a version that reads `inferenceGatewayAuthScheme: "sso"`.